**Which Claude SDKs drop pre-handover blocks from a stored turn**

A stored assistant turn may hold thinking blocks, `connector_text`, `tool_use` blocks, or a `server_tool_use` lacking a result, all placed before the turn's final `fallback` block (the marker of a switch to a fallback model). Three SDKs drop these automatically when the history is resent: C#, Go, and Java. The work is done by their beta client-side refusal fallback middleware: `BetaRefusalFallbackHandler`, `betafallback.BetaRefusalFallbackMiddleware()`, and `BetaRefusalFallbackInterceptor`, in that order.